**Tool list pinning in the Messages API**

Tool list pinning is a beta part of the MCP connector, which links Messages API requests to remote Model Context Protocol (MCP) servers without a separate client. Under the `mcp-client-2026-09-15` or `mcp-client-2026-11-21` beta header, the Claude API records the list of tools that each server returns. Once that list is pinned, Claude keeps receiving the same tools for the remainder of the conversation, even if the server is updated in the meantime. The feature exists because an MCP server is free to change its tools at any time.